Sharing files, database schemas, or other context data as resources comes with an obligation for a Model Context Protocol (MCP) server: it has to state that support in its capabilities. The 2026-07-28 specification phrases this as a MUST, not a recommendation. A server meets the requirement with a declaration such as this one, where the two inner fields are optional features:

```json
{"capabilities": {"resources": {"listChanged": true, "subscribe": true}}}
```

The key that does the declaring is `resources`, placed inside the `capabilities` object.